"Configuring Claude: Guidance for Enterprise Admins", a webinar from Anthropic, lists identity and access setup among the things Claude Enterprise admins will learn. The approach has two steps in order. Admins first connect SSO and SCIM. After that, they use groups and custom roles so that each team receives the right access and the right tools. The Anthropic Customer Success team presents the session.